**Send test** checks a fix before a disabled Claude API OpenTelemetry destination (an endpoint that receives spans) goes back into service. The full sequence starts with fixing whatever caused the disabling. Next, on the Claude Console's OpenTelemetry settings page, click the destination while the **Workspace** filter shows **All**, use **Send test**, and click **Enable**. Spans begin flowing again within about a minute. The **Delivery** column can keep showing **Failing** with the old error until the next delivery.